Stage changes are left to the user during a CRM deal cleanup. Even when an email or meeting note says "we signed," "we're moving forward," or "we went with [competitor]," or when the cadence of meetings shifts, Claude's instruction is to raise a flag and show the evidence without altering the `dealstage` field in HubSpot. The rule that stage is never changed automatically is the deal-stage check in the cleanup checklist of the `crm-autopilot` skill, from Anthropic's small-business plugin.